Rafael freelances for three clients. He pays for Claude himself, one client reaches Claude through its cloud vendor, and another routes staff through a company-run entry point. He wonders whether each arrangement calls for a different editor tool.

The same tool supports each of these arrangements. The Claude Code extension for VS Code works with four kinds of access: a claude.ai subscription, a Claude Console account that pays for API usage, a third-party provider, or an organization's Claude apps gateway. The third-party providers are Amazon Bedrock, Google Cloud's Agent Platform, and Microsoft Foundry. His own plan counts as a claude.ai subscription, and the client whose vendor is Amazon Bedrock falls under third-party providers. If the other client's entry point is a Claude apps gateway, it is supported too. On a third-party provider, features that need a claude.ai account aren't available.